A Go invoice-parsing service has extra request headers defined in its deployment environment. They seemed to do nothing in production, where an API key was also set in the environment. After the team upgraded the Claude library, the headers started appearing on outgoing calls.

This is a change in the Anthropic Go SDK v2, which uses API version `2026-10-21`. `ANTHROPIC_CUSTOM_HEADERS` and `ANTHROPIC_WEBHOOK_SIGNING_KEY` now apply to every client that `anthropic.NewClient` builds. Under v1 the SDK read these two variables only when neither the environment nor a profile on disk held a credential. A production key in `ANTHROPIC_API_KEY` therefore caused v1 to skip them.

Before moving to v2, the team should review both variables in each deployment. Values that the service should use can stay and will now take effect. Stale values that v1 happened to skip should be unset.